**We pinned the Anthropic SDK at 0.97 for the old self-hosted sandbox examples. That should still work with the claude-quickstarts version of the Claude Managed Agents examples, shouldn't it?**

No, 0.97 is now below the minimum. When the Claude Managed Agents self-hosted sandboxes examples moved from anthropics/claude-cookbooks to anthropics/claude-quickstarts, the SDK floor rose from 0.97 to 0.124. The new floor applies to both packages, `@anthropic-ai/sdk` and `anthropic`.

Version 0.124 is where per-session secrets arrived. The quickstart depends on them: on Daytona, Modal and Vercel, each sandbox gets a per-session secret rather than holding the environment key, and a work item that arrives without one is refused.